Lucía has spent two hours with Claude Code on tangents about styling and logging, and only the endpoint changes matter for what comes next. She wants the history shrunk now, with attention on the part she still needs.

Compaction is Claude Code's summarization of a conversation. It happens automatically near the auto-compact window, and she can also trigger it by hand:

```
/compact
```

A focus is optional and goes after the command:

```
/compact focus on the API changes
```

Before running it, Lucía should think about rules she stated only in chat, because such instructions may not survive compaction. Anything Claude must keep following can go in the project-root CLAUDE.md, the persistent instructions file, which does survive.